A staff scientist named Tomás has been asked to load a month of bench results into the lab's sample-tracking system, and he wonders whether the converter in his Claude setup is meant for that kind of job.

It is. The instrument-data-to-allotrope skill, in the bio-research plugin of Anthropic's anthropics/knowledge-work-plugins repository, is intended for scientists who need to standardize instrument data for LIMS (laboratory information management) systems, data lakes or downstream analysis. It names four common triggers for its use:

- converting instrument files
- standardizing lab data
- preparing data for upload to LIMS/ELN systems, an ELN being an electronic lab notebook
- generating parser code for production pipelines

The request from Tomás matches the third trigger. A data engineer on his team who wants parsing code for a recurring pipeline would match the fourth.